**Q: What's in the Slack message a gap owner gets from the regulatory-legal plugin?**

The gap-surfacer skill in Anthropic's claude-for-legal repository gives Claude this assignment template:

```
📋 New compliance gap assigned to you

Gap: [GAP-ID] — [requirement, one sentence]
Regulation: [name + link]
Policy affected: [policy name or "new policy needed"]
Due: [reg effective date]

View full gap tracker: /regulatory-legal:gaps
```

The owner therefore sees the gap's ID with a one-sentence requirement, the regulation's name and link, and the affected policy, or "new policy needed" where none exists. The due date shown is the regulation's effective date. The final line points to `/regulatory-legal:gaps` for the full tracker. Claude sends the message only after previewing it to the user and receiving an explicit yes.